**Jamf HR's Claude use cases**

Jamf's HR team put several Claude use cases into practice, as described in Anthropic's case study. Automated new hire data eliminates five years of manual copying and pasting from another software tool. A monthly policy review Skill flags compliance deadlines across regions before they are missed. An HR virtual agent deflects Tier 0 inquiries before they hit the service desk. Non-technical employees created many of the HR use cases.